# Before and after: edge cases in Claude Code 2.1.235 and 2.1.236

Anthropic changed how Claude Code, its agentic coding tool, handles several edge cases in these two releases. `SendMessage` carries messages between Claude Code sessions, and SIGTERM is the signal that asks a process to terminate.

| Situation | Before | After | Version |
|---|---|---|---|
| A message is too large for cross-session delivery | It was silently dropped | `SendMessage` refuses it up front | 2.1.235 |
| A rapid burst would exceed what the receiving session's inbox accepts | Messages were reported sent while being dropped | Further messages are refused up front | 2.1.236 |
| Enter is pressed on a slash-command typo or a command unavailable in the session | The closest fuzzy match ran | The problem is reported | 2.1.236 |
| SIGTERM arrives in print/SDK mode | An interrupted turn or synthetic tool denials were recorded before exit | Neither is recorded | 2.1.236 |

Some behavior stayed the same. Slash-command prefixes and aliases still run. After SIGTERM in print/SDK mode, running commands are still terminated, and the process still exits with code 143.

The macOS sandbox received a related tightening in 2.1.236 for wildcard read-deny rules, which are patterns such as `**/.env` that block reads of matching paths. Such a rule now wins inside a region where reads are otherwise allowed. When it matches a directory, it covers that directory's contents. Renaming the denied file does not get around it.